A result sent to a Claude Managed Agents session has to point back to the custom tool call that produced it. The link is an event ID: when the agent calls a tool that your code runs, the session emits an `agent.custom_tool_use` event whose `id` looks like `sevt_abc123`. Copy that `id` (`event.id` in TypeScript) into the reply. In the `user.custom_tool_result` event, it belongs in the field named `custom_tool_use_id`.

```typescript
await client.beta.sessions.events.send(session.id, {
  events: [{
    type: "user.custom_tool_result",
    custom_tool_use_id: event.id,
    content: [{ type: "text", text: "All 42 tests passed." }],
  }],
});
```